**Q: My MCP server and client both seem fine separately in the Claude Academy "Claude with Amazon Bedrock" project. How do I see the whole thing work with Claude, and what should happen?**

Start the main application:

```bash
uv run main.py
```

Then ask it to read a document, for example: "What is the contents of the report.pdf document?"

The expected flow has four steps:

1. Claude receives the list of available tools from your Model Context Protocol (MCP) client.
2. Claude decides to use the `read_doc_contents` tool.
3. Your client executes that tool on the MCP server.
4. Claude receives the document contents and responds.

This exercises both of the client's jobs in one run: listing the server's tools and calling one when Claude requests it.